**Loading both the local and root files in a monorepo**

To have Claude load the local `CLAUDE.md` along with the shared root file, an engineer working in a very large monorepo launches it from the directory of a single package or subsystem. Starting with just one such area is part of the more careful setup that bigger repositories require. Anthropic gives this advice in its December 2026 article "The path to an AI-native SDLC," where the question of whether Claude Code will work on one very large monorepo is answered yes, with that condition.